A product engineer at a quiz-game startup wants his service to attach the company's app to a Zoom meeting and take it off again later. He searches for a permission with "app" in its name and is unsure which one applies. The Zoom plugin, a partner-built Claude plugin in Anthropic's knowledge-work-plugins repository, settles it in the in-meeting apps table of its granular OAuth scopes reference, which pairs each Zoom API endpoint with its scopes. Adding a meeting app is listed with `meeting:write:open_app` and `meeting:write:open_app:admin`. Deleting a meeting app is listed with `meeting:delete:open_app` and `meeting:delete:open_app:admin`. The resource part of both names is `open_app`. Neither endpoint has a `:master` variant in the table, so the unsuffixed and `:admin` forms are the only ones given.